# Four files with YAML frontmatter in Claude Code plugins, compared

Several skills in Anthropic's plugin-dev toolkit, which guides the development of Claude Code plugins, describe a file that carries YAML frontmatter. They differ in what the file is for and what goes with the frontmatter.

| File | plugin-dev skill | Structure |
|---|---|---|
| Settings file | plugin-settings | YAML frontmatter plus a markdown body |
| Slash command | command-development | Markdown format with YAML frontmatter |
| Agent | agent-development | YAML frontmatter plus a system prompt |
| Skill | skill-development | SKILL.md with YAML frontmatter |

**Settings.** The settings file follows the name pattern `.claude/plugin-name.local.md`. It suits a plugin that must be configurable, keep per-project state or honor user preferences.

**Commands.** The frontmatter fields covered for slash commands are `description`, `argument-hint` and `allowed-tools`. The command-development skill also treats dynamic arguments and file references, bash execution for context, and command organization and namespacing. It applies when creating slash commands, defining their arguments or organizing a plugin's commands.

**Agents.** An agent's fields are `name`, `description`, `model`, `color` and `tools`. Its description carries `<example>` blocks for reliable triggering.

**Skills.** Where an agent's description relies on `<example>` blocks, a skill has a strong trigger description with specific phrases. The writing style is imperative/infinitive form and third person. Content follows progressive disclosure (metadata → SKILL.md → resources), and bundled resources go in `references/`, `examples/` and `scripts/`.